`{"type": "adaptive"}` is the `thinking` value to choose on the Claude API when one request combines JSON output with tools that the developer defined. The reason is a behavior of Claude Haiku 5.5 with thinking off: it can skip a tool call that the task needs. Omitting `thinking` altogether also selects adaptive thinking.

```json
"thinking": {"type": "adaptive"}
```